A team lead who answers for her group's AI spending doesn't want a tool quietly choosing which models run a long porting job. She wants to know when she gets to choose.

In Anthropic's Claude Code Migration Kit, that moment is the feasibility gate. The prompt `prompts/00-feasibility.md` has Claude write a "Model plan" that recommends a model tier for each phase of the migration in her repository, with one line of reasoning per phase. The prompt, written in the user's voice, describes it as "a decision I make at this gate, not a default."

Her choices then carry forward explicitly. Every post-feasibility prompt, numbered 01–06, takes the chosen models as `[model]` parameters, which she fills in with the models she picked.